Confirming that a Claude Managed Agents session was created takes two steps in Go: test `err`, then print what came back. Once `err` from `client.Beta.Sessions.New` is known to be nil, the line `fmt.Printf("Session ID: %s, status: %s\n", session.ID, session.Status)` shows the new session's identifier and status. Both values come straight from the session object in the response, through its `ID` and `Status` fields.